# Design note: a local project inventory built on the Claude Compliance API

**Goal.** Keep a table with one row per project, filled from the Claude Compliance API.

**Data flow.** A job collects project IDs from the Compliance API's projects list endpoint. For each ID it calls `GET /v1/compliance/apps/projects/{project_id}`, which returns the detailed information of that one project. The `project_id` path parameter is a string and takes the ID as the list endpoint returned it, for example `claude_proj_abc123`, so the job passes the value through unchanged.

**Primary key.** The table stores the returned `id` in full. Project identifiers are opaque, and they do not share a single prefix: both `claude_proj_` and `chan_` are in use. Three rules follow for the job. It matches rows by comparing whole strings. It has no validation that demands `claude_proj_` at the start, because that would reject valid projects. It derives nothing from the prefix, and it fills the "kind" column from the boolean `is_coordinated`, which is true when a project's conversations are remote sessions and false when they are chats.

**Timestamps.** Two date-time columns copy `created_at`, the moment of creation, and `updated_at`, the moment of the last update.

**Rejected idea: using `updated_at` as a "last activity" column.** For a project with `is_coordinated` true, `updated_at` moves only when the project's own record changes, and a message in one of its sessions does not move it. Such a project could have recent messages in its sessions while showing an old `updated_at`. The column is therefore labeled "last updated", and the inventory makes no claim about session activity from it.